**Pre-approving built-in tools through settings in GitHub Actions**

Tool approval for a Claude Code GitHub Actions workflow doesn't have to live among the CLI arguments in `claude_args`. Built-in tools can be approved in advance in Claude Code settings, which the action reads from its `settings` input as inline JSON text or as the path of a settings JSON file. The setting to include there is a `permissions.allow` rule.